**Getting file edits into the scheduled Sentry triage agent**

After editing a file such as `agents/sentry-triage.md`, a user of the Sentry triage quickstart in anthropics/claude-quickstarts needs the change published and the scheduled deployment pointed at it. One step covers both: the edits become a new version of the Claude Managed Agent, and the deployment is re-pinned to that version. The existing Sentry credential is kept and reused along the way. That step is a second run of `./agents/setup.sh`.